"Evals for taste: Hill-climbing a slide-generation agent" is the title of a session of Code w/ Claude 2026. The title names its subject: evals, meaning evaluations, applied to an agent that generates slides. Its description covers a rubric-driven, replayable eval system that was built from real user projects and later evolved into a development flywheel.